**Can someone show me a curl command that fetches one version of a Code Artifact with my Compliance API key?**

Set `ARTIFACT_ID`, `VERSION_ID` and `ANTHROPIC_COMPLIANCE_API_KEY` in your shell, then run:

```bash
curl https://api.anthropic.com/v1/compliance/apps/code/artifacts/$ARTIFACT_ID/versions/$VERSION_ID \
    -H 'anthropic-version: 2026-10-21' \
    -H "Authorization: Bearer $ANTHROPIC_COMPLIANCE_API_KEY"
```

This calls the Compliance API's Download Code Artifact Version Content endpoint. Your key travels in the `Authorization` header as a Bearer token, and the `anthropic-version` header is set to `2026-10-21`. `ARTIFACT_ID` is the Artifact's tagged ID, such as `cart_abc123`, while `VERSION_ID` is an opaque identifier from that Artifact's `versions` list. The version's content streams back as the response body, in chunks with no `Content-Length`, so count a transfer that aborts before its last chunk as failed.